**How `redacted_thinking` and `thinking` blocks are handled**

`redacted_thinking` and `thinking` are the block types in which Claude's thinking appears in a Claude API response. Working with them involves four things: summaries, signatures, streaming and sending them back. Both types must be returned unchanged with the assistant turn they came in. A `thinking` block rebuilt without its signature fails with this 400 error:

```text
messages.{i}.content.{j}.thinking.signature: Field required
```

A thinking block can't be written by hand, so the one from the response is the one to send.